**Starting and stopping the Zoom Contact Center SDK on Android**

Two lifecycle rules apply to a native Android app that uses the Zoom Contact Center SDK for Android. When the app tears down, it releases the SDK's services, and when it sets the SDK up, it does so in this method:

```
Application.onCreate
```

Both rules are listed under "Hard Guardrails" in the partner-built Zoom plugin's skill named `contact-center/android`, in Anthropic's anthropics/knowledge-work-plugins repository.